The `/alts-brief` skill in Anthropic's Claude for Financial Advisors plugin notes that lockup and liquidity terms usually live in a fund's own documents rather than in a platform field. Such terms include the lockup end date, redemption windows or gates, or "committed capital, no redemption" for drawdown funds. Claude is told never to assume a standard lockup for a structure. A missing term is marked "not available", with the platform's own words, when a read answered without it, and "— pending [source]" when nothing has answered yet or an error kept it from a read.